**Troubleshooting: sandboxes on GKE can't resolve hostnames**

**Symptom.** The `cma-sandboxes` Helm chart, which runs one Claude Managed Agents (beta) sandbox pod per session, installed without errors on a new Google Kubernetes Engine (GKE) Standard cluster. The sandboxes nevertheless fail to resolve hostnames.

**Cause.** The values file, `cma-values.yaml`, lacks a top-level `gke` setting. Whether that setting is needed depends on how the cluster does DNS. Autopilot clusters need it, and new Standard clusters need it by default. On a new Standard cluster with the default setup, the install still succeeds when the setting is missing, so the omission shows up only as failed lookups.

**Diagnosis.** For a Standard cluster, open the cluster's page in the Google Cloud console and read the **DNS provider** field. Autopilot clusters use Cloud DNS. If the provider is kube-dns, check for NodeLocal DNSCache:

```bash
kubectl -n kube-system get pods
```

The cluster runs the cache if `node-local-dns` pods appear in the list.

**Fix.** Match the setting to what you found.

- With Cloud DNS, whether or not NodeLocal DNSCache is present, add `gke: {dns: cloudDns}`.
- With kube-dns and NodeLocal DNSCache, which is the default on new Standard clusters, add `gke: {dns: nodeLocalCache, kubeDnsUpstreamIP: <address>}`. Print the address with this command:

```bash
kubectl -n kube-system get svc kube-dns-upstream -o jsonpath='{.spec.clusterIP}'
```

- With kube-dns and no cache, no `gke` setting is necessary.